**A validator that is too strict for future releases**

Jonas stores context-usage snapshots from his agent in a metrics database. His validator rejects any object containing a key it hasn't seen, and he worries that an upgrade will break ingestion.

The snapshots are `SDKContextUsage` objects, the structured `/context` report in the TypeScript Agent SDK (exported from v0.3.232). Claude Code evolves this type additively: new data arrives as optional fields, and existing fields aren't reshaped. A check that fails on unknown keys could therefore reject a valid report from a later release.

The right approach is to read the fields the application knows and ignore any it doesn't recognize. Jonas can copy out just what he stores:

```typescript
import type { SDKContextUsage } from "@anthropic-ai/claude-agent-sdk";

function toRow(usage: SDKContextUsage) {
  const { model, total_tokens, raw_max_tokens, percentage } = usage;
  return { model, total_tokens, raw_max_tokens, percentage };
}
```